Compare a synchronous middleware function in the Anthropic Python SDK, which intercepts requests and responses, with its async version:

| Synchronous | Async |
|---|---|
| `def` | `async def` |
| `call_next(request)` | `await call_next(request)` |
| `CallNext` | `AsyncCallNext` |
| `APIResponse` | `AsyncAPIResponse` |

```python
async def status_middleware(
    request: APIRequest, call_next: AsyncCallNext
) -> AsyncAPIResponse[Any]:
    response = await call_next(request)
    print(response.status_code)
    return response
```

The right-hand column is required whenever the function is registered on `AsyncAnthropic`, because that client accepts only async middleware.